# Predict the outcome: four Managed Agents networking exercises

Each exercise gives part of the `config` for a Claude Managed Agents cloud environment (beta, header `managed-agents-2026-04-01`) in Python SDK syntax. An environment is the sandbox configuration that sessions run in.

**Exercise 1.** `"networking": {"type": "limited"}` with no other fields. A command in the sandbox requests a page over port 443, then the agent reads a GitHub repository attached to the session.

*Answer:* No hosts are allowed, so the request gets a 403 that names the blocked host; port 80 behaves the same way. The attached repository stays available, as do attached files and memory stores.

**Exercise 2.** `"packages": {"pip": ["pandas"]}` together with `"networking": {"type": "limited"}`.

*Answer:* The API rejects the request with a 400 error. The `packages` field installs software before the agent uses the sandbox, and under `limited` networking it requires `"allow_package_managers": True`.

**Exercise 3.** `"networking": {"type": "limited", "allow_package_managers": True, "allow_mcp_servers": True}`. The agent calls `web_search`, then `web_fetch`.

*Answer:* Neither call returns a search result or a page. These tools run on Anthropic's servers, yet under `limited` networking `allowed_hosts` governs them, and here it lists nothing. The two `allow_` flags contribute no hosts to these tools.

**Exercise 4.** The API create request contains `"type": "cloud"` and no `networking` key.

*Answer:* The environment gets `unrestricted` networking. The Claude Console form differs: it begins with **Limited** selected and nothing else allowed. API requests should always set `networking` explicitly.